To avoid conditional logic, an SDK contributor proposes a shortcut for an MCP client: Base64-encode every tool argument that gets copied into an HTTP header.

SEP-2243, the MCP proposal that standardizes headers for the Streamable HTTP transport (created 2026-02-04, now Final), weighed this "always encode" option for `Mcp-Param-{Name}` headers, which mirror tool parameters, and rejected it. The option has the simplest rules and no ambiguity. However, plain ASCII values become unreadable, and intermediaries must decode Base64 to inspect any value. That undermines the purpose of the SEP, which is letting load balancers and proxies route on simple, readable values.

The contributor should send plain ASCII unchanged and encode only values with non-ASCII characters, leading or trailing whitespace, or control characters, wrapping them as `=?base64?{value}?=`. Because the SEP preserves the design as accepted, the current MCP specification settles the binding rules.